**Self-check: file expiry with the Claude API Go SDK**

These questions concern the Claude Files API as used from Go through `client.Files` (SDK 1.65.0 or later). In the call below, `report` is an open handle to `report.pdf`.

```go
temporary, err := client.Files.Upload(ctx, anthropic.FileUploadParams{
    File:             anthropic.File(report, "report.pdf", "application/pdf"),
    ExpiresInSeconds: anthropic.Int(86400),
})
```

**1. When does this file expire, and where can the program see that?**
It expires 86,400 seconds, or one day, after the upload. The returned metadata exposes `temporary.ExpiresAt` along with `temporary.ID`.

**2. Which of 1,800, 3,600, 7,776,000 and 8,000,000 are valid for `ExpiresInSeconds`?**
The middle two are valid, and they are the limits of the range: 3,600 is one hour and 7,776,000 is 90 days. The other two fall outside it. Only whole seconds are accepted.

**3. A developer meant to keep the file for a week. Can the one-day setting be edited?**
No. An expiry cannot be changed after the upload.

**4. What does `ExpiresAt` contain if `ExpiresInSeconds` is left out?**
The file has no expiry, and the field is the zero `time.Time`.

**5. Should the request include `files-api-2025-04-14`?**
It should not. That header belongs to older beta-era code, and requests that send it get the expiry value back only when one has been set. Use `client.Files` with no beta header.

**6. Does an expiry prove that the file's data is deleted at that time?**
No. Expiry gives no guarantee of deletion. Before relying on it for data handling, read File expiration at `https://platform.claude.com/docs/en/build-with-claude/files.md`.